**Building a cost spreadsheet for a browsing agent**

*Finance asked me to model spend for an agent that uses Claude's browser use tool. Which line items belong in the sheet?*

Standard tool use pricing applies, and the tool's own token use splits into two parts. The first is overhead on each request for declaring `browser_toolset_20260801`, about 6,600 input tokens with the default member tools. The second is whatever your executor, the code that runs the browser actions, returns to Claude. Give that part two rows. Screenshots and zoom images are billed as image input. Text results, such as accessibility trees, page text, and console or network entries, also consume tokens.